**Q: I keep seeing "Server Card WG" mentioned in Model Context Protocol discussions. What is that group for?**

The MCP Server Card Working Group is one of the Working Groups of the Model Context Protocol (MCP). Its mission is about discovery: it exists to define mechanisms that help people and software find MCP servers and use them, relying on common discovery mechanisms to do so. A second part of the mission looks outward. Discovery is also being standardized in the wider AI ecosystem, and the group is meant to provide guidance on how MCP server discovery fits with those broader standardization efforts. The concrete artifact it works on is the MCP Server Card, a document in a standardized format that a client can discover for a given server.